**Q: Finance is asking me for the most our Claude API usage could cost in a month. I found the Console's rate limits page, but is that the right place?**

You want a different page. The figure finance is asking about is the spend limit, which is the maximum monthly cost for Claude API usage, and the Claude Console shows it at `https://platform.claude.com/spending/spend-limits`. The page you found, `https://platform.claude.com/spending/rate-limits`, is for rate limits, which are caps on requests and tokens per minute. Spend limits are part of your organization's usage tier, and an organization can move to a higher tier over time, with each tier having its own spend limit.